Mouse and keyboard control is typically paired with two other tools when a model such as `claude-opus-5-6` works on a desktop through the Claude API. Declaring them is optional, and they go in the same `tools` array as the computer use toolset. One is the text editor tool, of type `text_editor_20250728` with the name `str_replace_based_edit_tool`. The other is the bash tool, of type `bash_20250124` with the name `bash`. A Python SDK version follows.

```python
client = anthropic.Anthropic()

desktop_tools = [
    {"type": "computer_toolset_20260801"},
    {"type": "text_editor_20250728", "name": "str_replace_based_edit_tool"},
    {"type": "bash_20250124", "name": "bash"},
]

response = client.messages.create(
    model="claude-opus-5-6",
    max_tokens=1024,
    tools=desktop_tools,
    messages=[{"role": "user", "content": "Save a picture of a cat to my desktop."}],
)
```